More choice on two questions, how to build agents and where to deploy Claude, is what Anthropic says customers gain from a pair of options on Amazon Web Services (AWS). The enterprise announcement "New ways to build with Claude on AWS" names both: one is Claude Managed Agents for Amazon Bedrock, and the other is Claude via AWS AI Factories.